**Troubleshooting: jobs on Claude Fable 5 time out or appear frozen**

*What you see.* After a switch to Claude Fable 5, the client drops connections on hard tasks, users stare at an unchanging screen, or a worker process sits blocked waiting for a run to end.

*Likely cause.* Claude Fable 5 takes longer turns by default, and few changes affect adopting teams as much as this one. At higher effort settings (effort controls the trade-off between intelligence, latency, and cost), an individual request on a hard task can last many minutes. Tasks that call for context gathering, building, and self-verification are especially likely to run long. An autonomous run can continue for hours.

*Why length alone is not a fault.* Long-horizon autonomy is one of the improvements over Claude Opus 4.8: Claude Fable 5 stays productive through multiday, goal-directed runs and retains its instructions well across long, complex tasks. It is also significantly more dependable than Claude Opus 4.8 at dispatching parallel subagents (helper agents that work on parts of a task at the same time) and keeping them going, and it reliably manages ongoing communication with long-running subagents and peer agents. A run that has been active for a long time may still be making progress.

*Fixes.* These changes are best made before migrating, but they are also the repair afterward.

- Adjust client timeouts so that they fit requests of many minutes.
- Review how the application handles streaming.
- Update user-facing progress indicators so that a long turn does not look like a hang.
- Consider restructuring the harness, the code that launches and supervises the model, so that it checks on runs asynchronously instead of blocking. A scheduled job that looks in on a run is one way to do this.